One applicant for Rashid's auto repair shop sent a strong but brief resume that gives no way to judge his diagnostic work. Rashid doesn't want to throw him out over a gap, but he also can't give credit for something he hasn't seen.

Anthropic's Small Business plugin handles this case in its hiring-screener skill. Alongside the 0 to 3 scores in its rubric, there is a dash (—), meaning "Cannot assess from what was submitted." The dash is not a zero. A 0 means the thing is absent or the evidence points the other way. A dash instead routes the candidate to the "cannot assess" band and generates a question, not a rejection. It also drops out of the scoring math on both sides, so the missing fact doesn't act like a zero. Rashid ends up with something specific to ask the applicant.